Switching a Claude API application to a smaller model may cut seconds while also changing its answers, and timing alone cannot reveal the second effect. Calling the change a win takes an eval, a test showing that quality held on the project's own workload. Where the project has none, changes stay proposals and timings carry the label "quality not checked". The way to get that missing test built is to run `/claude-api build-eval`.